**Q: Material certification, first article inspection, certificate of conformance: I keep mixing these three up. How does the Claude for Manufacturing supplier-quote-request skill tell them apart?**

They are three separate entries in the skill's list of quality clauses, the requirements a supplier must meet before it may ship a part, and each asks for a different document.

- **Material certification** obliges the supplier to supply mill certs traceable to the heat or lot.
- **First article inspection** obliges the supplier to submit a full dimensional report on the first production part before running the balance of the order.
- **Certificate of conformance** obliges the supplier to ship with a signed statement of conformance, one per lot.

Put briefly, the first concerns the material, the second concerns the dimensions of the first production part, and the third is a signed statement that accompanies each lot.